`references/` is an optional directory in an Agent Skills skill folder that contains additional documentation for agents to read when they need it. Typical contents include `REFERENCE.md`, a detailed technical reference, and `FORMS.md`, which holds form templates or structured data formats. It can also hold domain-specific files such as `finance.md` or `legal.md`. The directory is a recommended convention and sits alongside the required `SKILL.md` file.